`auth_method_type` is an optional field on the `mcp_server_created` activity, which the Claude Compliance API feed (GET `/v1/compliance/activities`) records when an MCP server is added to the organization. The field shows how the connector authenticates and takes one of four values: `no_auth`, `oauth`, `static_headers` or `unspecified`. It is present only when the request declared the authentication method, and it is absent otherwise.